**Pull request description: context editing for the report agent loop (Claude API, Java)**

**Summary.** This change adds context editing to the tool-calling loop in our Java report generator. In the Claude API Java SDK, context editing is a beta feature, configured on the request with `.contextManagement(BetaContextManagementConfig.builder()...)`.

**Why the client call changes.** `BetaContextManagementConfig` is defined in `com.anthropic.models.beta.messages`, the package that pairs with `client.beta().messages()`. The loop previously called `client.messages()`, so both the call and the request type's import move to the beta side.

```java
// removed
import com.anthropic.models.messages.MessageCreateParams;
import com.anthropic.models.messages.ToolBash20250124;
import com.anthropic.models.messages.ToolTextEditor20250728;

// added
import com.anthropic.models.beta.messages.MessageCreateParams;
import com.anthropic.models.beta.messages.BetaContextManagementConfig;
```

**Why the tool imports go away.** `ToolBash20250124` and `ToolTextEditor20250728` belong to the non-beta `Tool*` group in `com.anthropic.models.messages`. Tool classes meant for the beta endpoint are named on the pattern `BetaTool*` and come from `com.anthropic.models.beta.messages`. The loop's tool definitions need to be taken from that group before this merges.

**A note on the shorter beta prefix.** Reviewers will find two similar package names in the SDK. `com.anthropic.models.beta` supplies `AnthropicBeta`, the beta-flag constants, while `com.anthropic.models.beta.messages` supplies the endpoint's types. The configuration class above is in the longer one.

**Still to check.** The edit strategy is a `BetaClearToolUses20250919Edit`, and its trigger is a `BetaInputTokensTrigger` that is built separately and handed to the edit's builder. The edit builder has no `.inputTokensTrigger(N)` shortcut.